The capability you need tells you which Claude API web tool version introduced it. Response-inclusion control arrived with `web_fetch_20260318` and `web_search_20260318`. An option to bypass the cache came to web fetch in `web_fetch_20260309`. Dynamic content filtering was added in `web_fetch_20260209` and `web_search_20260209`. An application that needs none of a newer version's additions can stay on the older `type`, since both remain current. This relationship between versions is called capability-keyed.